A newly created Claude Enterprise organization starts with chat and Cowork already combined into one experience, so its members don't choose between the two before a task. The reason is a default: Anthropic states that new Enterprise organizations have Unified Claude, the feature that joins chat and Cowork, switched on from the start.